**Q: I've worked in drug safety for years, so I care about this part. How finely does the clinical-trial-protocol skill in anthropics/healthcare split up adverse events?**

Its table of contents divides Section 8.3, Adverse Events and Serious Adverse Events, into nine subsections:

- 8.3.1 Definition of Adverse Events (AE)
- 8.3.2 Definition of Serious Adverse Events (SAE)
- 8.3.3 Classification of an Adverse Event
- 8.3.4 Time Period and Frequency for Event Assessment and Follow-Up
- 8.3.5 Adverse Event Reporting
- 8.3.6 Serious Adverse Event Reporting
- 8.3.7 Reporting Events to Participants
- 8.3.8 Events of Special Interest
- 8.3.9 Reporting of Pregnancy

AEs and SAEs each get their own definition and reporting subsection. Unanticipated problems are treated separately in 8.4.